`message.content[0].text` reads the generated text in the basic example of Claude Academy's "Building with the Claude API" course, where `message` is the value returned by `client.messages.create()` in the Anthropic Python SDK. That return value is a response object holding Claude's generated text along with metadata about the request, and this expression picks out just the readable text.

```python
from anthropic import Anthropic

client = Anthropic()

message = client.messages.create(
    model="claude-haiku-4-5",
    max_tokens=1000,
    messages=[{"role": "user", "content": "What is quantum computing? Answer in one sentence"}]
)

message.content[0].text
```